Describing a numeric distribution fully means answering five questions. Is it normal, right-skewed, left-skewed, bimodal, uniform or heavy-tailed? Where are the mean and median, and how far apart are they? How wide is the spread, by standard deviation or interquartile range? How many outliers appear, and how extreme are they? Does a natural limit apply, such as a floor of zero or a ceiling of 100%? Claude is asked to cover all five for each numeric distribution it analyzes under the statistical-analysis skill of Anthropic's Data Analyst plugin.